Building a mock server for offline tests, a developer of a board-meeting notes tool needs realistic data: what does Claude's response report after a refused request with 100,000 cached tokens is retried on another model at the reduced cost?

The feature involved is fallback credit, in beta on the Messages API. A retry that sends the refusal's `fallback_credit_token` and redeems it returns a `usage` object like this:

```json
{
  "usage": {
    "input_tokens": 32,
    "cache_creation_input_tokens": 0,
    "cache_read_input_tokens": 100000,
    "output_tokens": 264,
    "fallback_credit": { "status": { "type": "redeemed" } }
  }
}
```

All 100,000 credited tokens count as cache reads, and cache writes are 0, even though each model has its own prompt cache. The 32 input tokens and 264 output tokens are billed as usual, since the credit covers only what was read from the cache. The `redeemed` status confirms that the credit applied.